# Design Note: Packaging Our Claude Code Setup as a Plugin

**Context.** Our first repository has accumulated three pieces of Claude Code configuration. Two are skills, meaning markdown files of reusable instructions, knowledge, or workflows: a `/deploy` skill that runs our deployment checklist, and an API docs skill with endpoint patterns. The deployment skill was created after someone pasted the same multi-step procedure into chat for the third time, which is the usual trigger for capturing a playbook. The other trigger for a skill, typing the same prompt over and over to start a task, calls for saving that prompt as a user-invocable skill.

The third piece is a hook that runs ESLint after every file edit. A hook executes a script, HTTP request, MCP tool call, prompt, or subagent when Claude Code reaches a lifecycle event. We chose one because linting must occur on every matching event without a request from us.

**Problem.** A second repository now needs the same setup.

**Decision.** Package it as a plugin. Plugins are the packaging layer of Claude Code, and a second repository needing the same setup is the trigger for making one. A plugin bundles skills, hooks, subagents, and MCP servers into one installable unit, so our two skills and our hook can travel together.

**Consequences.**

- Skills delivered by a plugin are namespaced, in the form `/my-plugin:review`. The namespace is what allows several plugins to coexist.
- The same unit can be reused across further repositories.
- If other people want the setup, a marketplace is the route for distributing it to them.